A phone photo of a chair can be converted into a 3D object, placed in a photorealistic scene, given a new style through a text prompt and repositioned as the rendered image refreshes in real time. The engine that does this costs nothing to use and depends on open-source models and algorithms, and according to its team, people can run it on their own GPUs. It is called Custom Universe, and it was the third-place project at Anthropic's Claude Opus 4.8 Build Day hackathon.